"Transform Legacy Systems into Strategic Assets: Code Modernization with AI," an on-demand webinar by Anthropic and Deloitte, lists "Real-World Modernization Strategies" among the things viewers will learn. Under that heading, the webinar covers tested frameworks for decommissioning legacy mainframe batch jobs. Serverless functions are the technology that these frameworks use in decommissioning the batch jobs.